Titled pieces of text with tags attached are supplied to the freeform breakout of Anthropic's Agent SDK workshop as a JSON array in this form:

```json
[{"id": "...", "title": "...", "body": "...", "tags": ["..."]}]
```

Two file names accept that shape, `knowledge_base.json` and `documents.json`, and a participant may provide one of them or the pair in `02-breakouts/freeform/data`. The tool category fed by these files is called `knowledge`.